**The `fable` and `best` aliases in Claude apps gateway sessions**

The `fable` and `best` model aliases were changed in Claude Code 2.1.257 so that, in Claude apps gateway sessions, they kept resolving to Fable 5 for the time being. The same release had made Claude Fable 5.1 the default Fable model, but gateways not yet configured for Fable 5.1 reject it. A user in a gateway session who wants Fable 5.1 picks it in the `/model` picker.